`enforcement_actions` lists the open restrictions and bans on a Claude Platform user profile and is empty when there are none. Each entry has `type` (`restriction` or `ban`), `id` (starting with `enac_`), `reason` (why Anthropic opened it), `action` (what the end customer can do to clear it, always `null`), `opened_at` (when it was opened), and `expires_at` (when it ends by itself, `null` with no end date).

```json
{
  "type": "restriction",
  "id": "enac_011CZkZEq4TnWb7xLfRgPm2v",
  "reason": "fraud_or_abuse",
  "action": null,
  "opened_at": "2026-10-02T19:30:00Z",
  "expires_at": null
}
```